`mongodb-connection` is a skill included in MongoDB (Self-Managed MCP), a Claude marketplace plugin that connects to MongoDB deployments through a self-managed MongoDB MCP Server. The skill optimizes MongoDB client connection configuration. Its description names pools, timeouts and patterns as the parts of that configuration, and says that it applies to any supported driver language.